**How do I turn web fetching off completely?**

*I set the allowed hosts list to empty in Claude Desktop on third-party (3P) and thought that was enough. Does it cover Code sessions?*

An empty list alone doesn't do it, because the list doesn't limit Web Fetch in Code sessions. To block all fetches, Code sessions included, make two changes:

1. Set `allowedEgressHosts` to `[]`.
2. Add `"WebFetch"` to `disabledBuiltinTools`.

A third step applies if your organization routes Web Fetch through its own MCP server. That server makes the requests itself and isn't limited by `allowedEgressHosts`, so you also have to stop that server's fetches.